**Q: I want to draw a progress stepper the moment a workflow begins. What data do I get up front?**

**A:** The `workflow_run.created` event in Claude Managed Agents (beta) signals that the agent started a run, so start tracking it as open. It gives you `workflow_run_id`, the run's `name` and `description`, and `phases`, the named stages the workflow declares:

```json
{
  "type": "workflow_run.created",
  "workflow_run_id": "wrun_01J8XkN5uT3vHpLqRfWdY2",
  "name": "Find change-of-control clauses",
  "description": "Reads each contract and lists those that have the clause.",
  "phases": [
    { "id": "wrph_01Kd3b7c9", "name": "Reconcile the findings", "description": null }
  ]
}
```

This example is shortened. Each phase has an `id`, a `name`, and a `description`. Plan for two gaps: `phases` always appears but may be an empty list, and a `description` is `null` when the workflow supplies none.